A user profile is still required for an end customer who isn't eligible for Enterprise Frontier Safeguards (EFS), or who gets neither EFS nor zero data retention (ZDR) from the platform. The platform creates it if none exists and doesn't mark it as eligible. Each of the customer's Claude requests includes the profile's ID and goes through the workspace without EFS. The workspace with EFS on is never used for them: EFS applies to every request there, and the platform's bucket holds the resulting safety data.